# Troubleshooting: finding out what the Data Analyst did in the Multi-Agent Research System

**Applies to:** the Python `research-agent` demo in the `anthropics/claude-agent-sdk-demos` repository.

**Situation.** A run has finished, and you want to see how a chart was produced or check on one you expected.

**Check the output folders.** Charts are the job of the Data Analyst, the subagent that extracts metrics and generates visualizations using `Glob`, `Read`, `Bash` and `Write`. PNG files belong in `files/charts/`, and data summaries belong in `files/data/`.

**Open the session logs.** Logs are written to a folder named in the form `logs/session_YYYYMMDD_HHMMSS/`. It holds two files: `transcript.txt`, the human-readable conversation, and `tool_calls.jsonl`, a structured log of tool usage.

Start with `transcript.txt`, where an entry names the agent and the tool and then gives the input:

```
[DATA-ANALYST-1] → Bash
    Input: python matplotlib chart generation
```

Then turn to `tool_calls.jsonl`. A `tool_call_start` event carries `agent_id` and `tool_name`, and a `tool_call_complete` event carries `success` and `output_size`:

```json
{"event":"tool_call_complete","success":true,"output_size":15234}
```

**How a call is matched to its agent.** The demo's hooks, which intercept each tool call, identify the calling subagent by `parent_tool_use_id`. For example, when the Lead Agent spawns a Researcher through the `Task` tool and gets the ID "task_123", all tool calls from that Researcher include `parent_tool_use_id = "task_123"`.